A small startup's backend developer, Amara, wants her Model Context Protocol (MCP) server to start closing connections during long jobs, but many customers run older clients she cannot update.

SEP-1699, created on 2025-10-22 for the Streamable HTTP transport, addresses an old client paired with a new server. It finds no backward incompatibility, provided the client already implements proper resuming logic for server-sent events (SSE). An old client should treat the server's at-will disconnect the same as a network failure, and the `retry` field, which tells the client how long to wait before reconnecting, is part of the SSE standard. The condition matters: Amara checks whether her customers' clients resume SSE streams properly, since the assurance covers only those that do. The current MCP specification, rather than this historical proposal, is authoritative.